A pre-kindergarten through grade 12 teacher who wants an AI course that offers both a quiz and a marker of completion has an option on Claude Academy. Beyond its ten lessons, one course there lists a quiz and then a badge at the bottom of its outline, labeled "Course Quiz" and "Completion badge". That course is "AI Fluency for pK–12 Educators", whose final lesson falls under the heading "Conclusion and badge".